A new hire inherits an older webinar bot and wants to understand why it sometimes fetches a second credential before joining and sometimes does not. The code matches the pre-February 2026 flow in the bot-authentication reference of the partner-built Zoom plugin for Claude:

```javascript
const signature = await generateSignature(sdkKey, sdkSecret, meetingNumber, 0);

let zakToken = null;
if (meetingRequiresAuth) {
  zakToken = await getZAKToken(accessToken);
}

await ZoomMtg.join({
  signature: signature,
  sdkKey: sdkKey,
  meetingNumber: meetingNumber,
  passWord: password,
  userName: "Meeting Bot",
  zak: zakToken,  // Optional
});
```

The JWT signature comes first and is always required; role `0` means participant. A ZAK (Zoom Access Key) token, which authenticates the bot as a Zoom user, is fetched only when the meeting admits authenticated users alone. It is then passed in the optional `zak` field. For external meetings, a ZAK or On-Behalf-Of token stops being optional on February 23, 2026.